Commuters using a station kiosk ask Claude for route advice. The kiosk's Rust code handles failures in one arm, `Err(CallError::Api(error))`, and its developer expected requests that take too long to land there as well.

They arrive elsewhere. The Claude API Rust SDK (in beta) reports a timed-out request as its own variant of the `CallError` enum, `CallError::Timeout(error)`, which is separate from `CallError::Api`. Giving it a dedicated arm lets the kiosk respond to slowness specifically, and a final catch-all arm hands any other error up to the caller:

```rust
use anthropic::CallError;

match client.messages().create(params).await {
    Ok(message) => println!("{}", message.text()),
    Err(CallError::Timeout(error)) => eprintln!("Timed out: {error}"),
    Err(error) => return Err(error.into()),
}
```

In the last arm, `error.into()` converts the error to the function's return type. The SDK also retries failed requests itself, and matching should rest on the variant, never on the message text.